Header-free access to the Claude Files API depends on which Java SDK release a project uses. The API itself is out of beta, so a call like the one below sends no beta header, but it is only supported on a sufficiently recent Anthropic Java SDK. The required release is 2.56.0 or any later one.

```java
FileMetadata meta = client.files().upload(
    FileUploadParams.builder()
        .file(Paths.get("/path/to/doc.pdf"))
        .build());
```